A developer at a design studio rejects anonymous callers with a plain "please log in" message, and connecting AI applications have no idea where to go next. Her service is a Model Context Protocol (MCP) server over HTTP.

MCP authorization defines the reply. When a client sends a request without a valid token, the server responds with `401 Unauthorized` and a `WWW-Authenticate` header. The header can point to the Protected Resource Metadata (PRM) document from RFC 9728, which tells clients which authorization servers the MCP server trusts. It should also name the scopes needed to access the resource:

```http
HTTP/1.1 401 Unauthorized
WWW-Authenticate: Bearer resource_metadata="https://your-server.com/.well-known/oauth-protected-resource/mcp",
                         scope="mcp:tools"
```

If she leaves out the `resource_metadata` pointer, her server must serve the PRM document at a well-known URI instead.